A `Notification` hook in Claude Code can be tested in three steps from the CLI. First, press `Shift+Tab` until the status bar reads `⏸ manual mode on`. Next, ask Claude to do something that requires permission. Then switch away from the terminal. A hook configured to send a desktop notification should now deliver one.